**The `worktree.sparsePaths` setting in Claude Code**

`worktree.sparsePaths` is a setting for `claude --worktree`, added in Claude Code 2.1.76 on March 14, 2026. It was intended for large monorepos, where it checks out only the directories that are needed. The mechanism underneath is git sparse-checkout. The setting applies to worktree sessions started with:

```bash
claude --worktree
```